**A whiteboard photo as input to Claude**

After a planning meeting, the only record is a photo of the whiteboard. A developer can send that image to a model such as Claude Opus 5.6 to have it read and analyzed. Claude Platform offers many features and tools, among them prompt caching, fast mode, computer use, streaming, file handling, web search and thinking, but the one that handles images is vision.